# Decision guide: what the `/pre-meeting` skill tells Claude to do

The `/pre-meeting` skill in Anthropic's Claude for Financial Advisors plugin produces a prep document for a client review meeting. Its instructions settle the following situations.

**Does the next step need the advisor's agreement?**
- If it saves a portfolio to the analytics platform (numbered source 8 in the skill), yes.
- If it runs a report on a report-only portfolio system (source 2), yes.
- These are the only two things the advisor is asked to agree to, and no save takes place without agreement.

**A system with client data is unavailable. What fills the gap?**
- If the advisor can provide the data, Claude uses what the advisor gives.
- If the advisor cannot, that part of the document is shown as pending.
- Made-up performance numbers, plan probabilities or client details are never an option.

**A topic would benefit from outside material. Where may it come from?**
- A connected, vetted provider is the only permitted origin.
- A web search of Claude's own choosing, a fetched link and recall are all excluded. A search requested by the advisor is the advisor's own.
- With no vetted provider connected, no outside source is used at all, and a market topic becomes a plain-English discussion point.

**Will the client see the document?**
- Claude flags content that is compliance-sensitive.
- If the document is going to be shared with the client, Claude recommends that the client-facing excerpts go through the `/compliance` skill.